**How to handle an off-format bid in the supplier-quote-request skill**

The supplier-quote-request skill of the Claude for Manufacturing plugin asks suppliers to bid in a mandated format. These are the instructions it gives Claude, at step 11, for a bid that does not follow that format or that comes from an unexpected supplier.

1. **Check every mandated field in turn.** Noticing what stands out is not the method. The fields are unit price at each quantity break, currency, lead time for first article and for production from a named event, tooling price or a statement that none is needed, tooling ownership, MOQ (minimum order quantity), validity, and quality clause acceptance.

2. **Mark the record.** A bid is `off_format` when any mandated field is missing or arrives in another shape. Each field not supplied is listed by name in `fields_missing`.

3. **Keep unpriced breaks.** If the package asked for a quantity break and the supplier did not price it, that break remains on the record with nulls. A buyer needs to see that gap more than any other.

4. **Draft a restatement request for the buyer to send.** It names the missing fields and asks for the bid in the package's format. The draft goes between these markers, with `HELD` as the alternative status under `supplier-loop.md`:

```
=== SUPPLIER EMAIL — SENDABLE — <supplier> ===
=== END ===
```

The email must contain nothing about other bids.

5. **Record the restated bid separately.** It receives a new `bid_ref` that `supersedes` the old one.

6. **Flag unknown senders.** A bid claiming to be from a supplier absent from the candidate list is ingested all the same, marked `not_confirmed_approved`, and flagged.